**Q: Despite the name, `subject_prefix` on a federation rule only acts as a prefix when it ends in an asterisk. Have I got that right?**

You have. In the Anthropic Terraform provider's `anthropic_federation_rules` data source, `match.subject_prefix` is a String compared with the `sub` claim of the verified JWT (JSON Web Token). The comparison is an exact match unless the value ends with `*`, in which case it is a prefix match.

The provider's documentation gives this placeholder example:

```
repo:my-org/my-repo:ref:refs/heads/main
```

That value has no trailing `*`, so it matches only a `sub` claim equal to the whole string. When you review rules in `items`, the last character of `subject_prefix` tells you which kind of match is in effect.